AWS GovCloud (US) is, according to Anthropic's announcement of November 30, 2026, the first region in which approved customers can use Claude Mythos with workloads subject to ITAR. The same announcement made Claude Mythos 5.2 available there through Amazon Bedrock. The ITAR statement applies to approved customers, since access to Claude Mythos 5.2 in the region is limited to verified organizations.